LawVu is listed in the Claude marketplace under the tagline "Operating system for in-house legal teams." In that listing, LawVu describes itself as the legal operating system for in-house corporate legal teams. The company says its single, unified platform brings together six areas of legal work: matter management, contract lifecycle management, spend, intake, documents and a knowledge base.